An estimator who lives in spreadsheets asks for the intake paperwork to be saved to his folder and left out of the chat, to keep the conversation short.

The customer-inquiry-intake skill in Claude for Manufacturing allows the saved copy but not the omission. It tells Claude to print every document it produces in the reply, in full. Saving a copy as Word or Excel is fine, never as `.txt`, but a file instead of the reply is not. The person reads the reply, where every delimited block and outbound check lives, so a document only on disk has been neither seen nor checked.

Three related rules follow `shared/replies.md`. A record handed to another skill is saved and summarised, never pasted as raw YAML. Memory blocks are written where the plant's memory lives. The name on an approval is asked for, never taken from the account.